Deciding after ten turns that another model would suit the task comes too late for that session in the Claude Managed Agents beta. The same is true of moving the session to a different inference geo. Both choices belong to the agent's model configuration, which cannot be altered once the session exists. To run with other values, a developer creates a session using `agent_with_overrides` and supplies a `model` override, where the geo setting is the `inference_geo` pin, validated against the workspace's `allowed_inference_geos` at session create.